Before choosing `claude-sonnet-5` for a product, an engineer might want to see how Claude Sonnet 5 fared in safety evaluations. Anthropic documents those evaluations in a dedicated document, which is found on the anthropic.com domain and not among the platform.claude.com pages. The address to open is https://www.anthropic.com/claude-sonnet-5-system-card, and the document there is the Claude Sonnet 5 system card.